**Q: I keep seeing "GrowSurf" in the Claude marketplace. What is it, exactly?**

GrowSurf appears in the Claude marketplace as a plugin, an add-on that gives Claude a set of tools for working with an outside service. This one is for GrowSurf referral and affiliate programs. The listing sums it up as "Build and manage GrowSurf referral and affiliate programs with Claude." So it covers both sides of the work: creating a program and managing one that exists. Its tools have names that begin with `growsurf_`, such as `growsurf_create_campaign` and `growsurf_get_campaign`, and the listing has an "Add to Claude" link.